**Getting a specific output format from an Agent Skill**

Suppose a skill must make the agent return its results in one particular format. Describing that format in paragraphs is the less dependable route. Agents match patterns well when they can see a concrete structure, so showing the format works better than talking about it. For authors of Agent Skills, this technique is called providing a template: the skill includes the actual output structure, and the agent produces its answer by following that structure.